**Guaranteeing some tool call while Claude picks the tool**

A routing step may need every request to end in one of `get_order_info`, `send_email` or `create_invoice`, never in plain text, without fixing which tool in advance. Check the model first: Claude Sonnet 5.6 and 5.5, Opus 5.6 and 5.5, Mythos 5.2 and 5.1, and Fable 5.2 and 5.1 answer such forced tool use with a 400 error. On the remaining models, forcing works with adaptive thinking but errors with manual extended thinking. The Messages API setting that produces this behavior is `tool_choice` set to `{"type": "any"}`.